**Q: We've been on Legacy ZDR for a while. I assume I can leave that setting alone and still attach a customer-managed key to a workspace?**

That assumption is wrong. In a Claude Platform organization with legacy zero data retention (Legacy ZDR), the **Encryption key** setting stays hidden until you choose **Standard data retention** for the workspace. Customer-managed encryption keys (CMEK) call for a workspace that retains data.

On the Data retention page of the Claude Console, select the workspace, select **Standard data retention**, then pick your AWS KMS key under **Encryption key**. Once you click **Save**, there's an extra step: click **Accept** on the data retention terms.

Attaching the key is irreversible. It can't be removed or replaced, and deleting it leaves the protected data unrecoverable by Anthropic.